An empty argument list is all that client construction needs in a CI job using workload identity federation against Anthropic's Admin API. The SDK or `ant` CLI trades the job's JWT for an access token and renews that token ahead of expiry; a JWT carrying `jti` is single-use by default and must be replaced before every process and refresh. Configuration comes from the environment: the `fdrl_...` rule ID, the organization UUID, and the JWT. The rule's `svac_...` target service account may also be named, in `ANTHROPIC_SERVICE_ACCOUNT_ID`.

```bash
export ANTHROPIC_FEDERATION_RULE_ID=fdrl_...
export ANTHROPIC_ORGANIZATION_ID=<org-uuid>
export ANTHROPIC_IDENTITY_TOKEN_FILE=/path/to/jwt
ant beta:organization retrieve
```